`sandbox_egress_restricted` is an error code that the Claude API's beta Update RBAC Group endpoint can return, and it comes with HTTP status 403. The code is the value of `error.details.error_code` in the response body. Besides this specific code, the endpoint (`POST /v1/organizations/rbac_groups/{rbac_group_id}`, for Claude Enterprise organizations only) can respond with the API's general HTTP errors, as any method can.